**`load_tokens()` and `save_tokens()` across SDK languages**

`load_tokens()` and `save_tokens()` connect Anthropic's Linked billing refresh sample (Claude Platform OAuth, beta) to your secret store, and you write them. The Python signatures are:

```python
def load_tokens(connection_id: str) -> ConnectionTokens: ...
def save_tokens(connection_id: str, tokens: ConnectionTokens) -> None: ...
```

TypeScript, Go, Java and PHP use `loadTokens()` and `saveTokens()`; C# uses `LoadTokens()` and `SaveTokens()`. Two other jobs are also yours: waiting and resending after a `429` or a `503` refusal, which the sample reports as an error, and pausing other customers' refreshes on every replica after a lost refresh.